**Q: After years of wiring up integrations, I'd like a rule of thumb: how should I think about combining Anthropic's tools on Claude Platform?**

Look for tools that cover complementary stages of a workflow: one gathers or discovers, another processes or acts. Anthropic-provided tools are designed to work together, and the common patterns are:

- Research: web search + code execution
- Coding: text editor + bash
- Cite-then-fetch: web search + web fetch
- Long-running: memory + any other tools
- All-in-one: computer use
- Browser agent: browser use

These are starting points, not prescriptions, so mix them to fit the task. An agent that reads full articles, computes over their figures and recalls earlier sessions could list web search, web fetch, code execution and memory in one `tools` array.